The build machine at a wind farm operator can reach only a short list of outside hosts. A developer there wants Claude to query turbine maintenance records, and the signature check on the downloaded Helm chart ends with `tuf refresh failed`. A colleague suggests skipping the check and installing anyway.

Skipping it is ruled out. A chart or image for a Claude Enterprise MCP tunnel that fails release verification must not be installed or run. Verification uses the cosign tool, and the error that cosign prints decides the fix.

For `tuf refresh failed`, the developer has two options:

- Allow the connection to `tuf-repo-cdn.sigstore.dev`.
- Verify from another machine.

The chart stays uninstalled for as long as it fails verification. If cosign prints an error other than `tuf refresh failed` or `no signatures found`, the developer contacts the Anthropic account team.